**Logging the first run times right after setup**

A setup script that registers a scheduled job in the Claude Managed Agents beta (`managed-agents-2026-04-01`) can record when the job will next fire without calculating it from the cron expression. The answer arrives in the response to the create request for the deployment. That response also reports the deployment's state in `status` and carries `paused_reason`. The next fire times are found under `schedule`, in `upcoming_runs_at`.